**Zero usage for a model that the organization clearly uses**

A Claude Enterprise report that was moved to the beta Usage and Cost Analytics API may come back with no rows for a busy model and no error either. Check the spelling in the filter first. The legacy Claude Enterprise reports answered an unrecognized model name with a 400 error, but the newer endpoints treat it as matching nothing. The parameter to inspect is `models[]`.